Some labels in an eval for a Claude application are ones that a reasonable person would dispute. To find them, the eval's owner can hand a strong model three things to read: the cases, the grading rubric and a few transcripts that have already been graded. The question put to the model is where a reasonable person would disagree with the assigned label. Done periodically, this strong-model review is a practice recommended for evals regardless of audit results.